"The call works, but where is my object?" asks a developer whose C# conference app collects attendee details from emails. The plan so far is to pull out the raw text and deserialize it manually.

That step is unnecessary. With structured outputs, where Claude's response follows a schema, the Claude C# SDK's `Create<T>()` overload parses each text block into `T`. The result is read from the content blocks: call `Parsed()` on each one, keep values of the wanted type, and take the first if there is one.

```csharp
var client = new AnthropicClient();

var response = await client.Messages.Create<ContactInfo>(new MessageCreateParams
{
    Model = Model.ClaudeOpus5_6,
    MaxTokens = 1024,
    Messages = [new UserMessageParam { Content = "Omar Haddad, omar@example.com, will attend." }],
});

if (response.Content.Select(block => block.Parsed()).OfType<ContactInfo>().FirstOrDefault() is { } contact)
{
    Console.WriteLine(contact);
}

public record ContactInfo
{
    public string Name { get; set; } = "";
    public string Email { get; set; } = "";
}
```

The `if` body runs only when a parsed `ContactInfo` was found.